Seven days is the limit for recovering a custom role deleted from your Cloud Storage setup for Enterprise Frontier Safeguards (EFS), a Claude Platform beta. Reapplying won't bring the role back; `gcloud iam roles undelete` will. When the trouble is a key version that was disabled, run `gcloud kms keys versions enable`, and run `restore` first if that version is scheduled for destruction. Altered grants or settings are fixed by another apply with identical values, after you confirm the plan destroys nothing. Contact your Anthropic account team about any failure outside these three.